**I can read `data/tls.key` fine from my shell, yet the `mcp-proxy` container can't open it. Aren't we the same user?**

No, you are different users. In the manual Docker Compose install of MCP tunnels on Claude Platform (research preview), the key that you generate with `openssl` is owned by your host user. The `mcp-proxy` container runs as non-root UID 65532 and reads the key through the `./data:/data:ro` bind mount. Without the world-read bit, it cannot open a host-owned file.

The reference fix is one command, run from `mcp-tunnel/` after creating the server certificate:

```bash
chmod 644 data/tls.key
```

This Compose setup is one reference approach, and you are responsible for adapting it to your organization's security requirements.